**Performance and CPU in Zoom Meeting SDK web integrations**

Anthropic's knowledge-work-plugins GitHub repository holds, under `partner-built/zoom-plugin`, a Claude plugin for planning, building and debugging Zoom integrations. Among its Meeting SDK materials is a reference titled "Web: Performance and CPU (Meeting SDK)", stored at `skills/meeting-sdk/web/references/web-performance-cpu.md` inside the plugin directory. Its opening claim is that common "meeting web" questions "boil down to resource usage and rendering constraints."

The reference begins with clarification before it offers any remedies. Three things about the integration should be established first. One is whether the integration uses Client View or Component View. Another is how many participants are expected and whether gallery view is required. The last is which devices are targeted, with low-end laptops, thin clients and mobile browsers given as the examples.

Once those answers are known, the reference turns to what it calls general levers. It asks for realistic expectations, because browsers combined with multi-video rendering are CPU-heavy. It advises against extra DOM or layout work around the meeting container, the part of the page that holds the meeting. It also says to ensure that SharedArrayBuffer / cross-origin isolation is configured, with the condition "when required". The performance reference does not spell out that configuration itself and instead points readers to a separate file, `sharedarraybuffer-gallery-view.md`.